Before sitting down with Claude to hire a bookkeeper, the co-founder of a small design studio wants to know what to have ready so the conversation goes quickly.

The job-post-builder skill in Anthropic's Small Business plugin collects ten fields in its role intake, the Phase 1 step that comes before any research or writing:

1. Role title
2. Team and function
3. Key responsibilities
4. Must-have qualifications
5. Nice-to-have qualifications
6. Location and remote policy
7. Compensation range
8. Existing JD (job description) or template
9. Offer delivery preference
10. Interview process

The role title is the exact title to be posted. Team and function means who the person reports to and works with. Location and remote policy is on-site, hybrid or fully remote. If the co-founder supplies most of these up front, the skill tells Claude to extract and confirm them rather than ask again.